**`content_mode` in the Anthropic Ruby SDK**

`content_mode` is the key that selects the OpenTelemetry content mode for a Claude API client in Ruby. Its value is a Ruby symbol, for example `:content`. The key sits two levels down in the arguments to `Anthropic::Client.new`: inside the `traces` hash, which is itself inside the `open_telemetry` hash.

```ruby
client = Anthropic::Client.new(open_telemetry: {traces: {content_mode: :content}})
```